**Setting the MCP tool call timeout in Claude Desktop**

The timeout on a call to an MCP (Model Context Protocol) tool became a managed setting on 2026-08-25, with Claude Desktop v1.37937.0. Its value is an integer, and its name depends on how the configuration is delivered. A local JSON file or bootstrap remote configuration writes it as `toolTimeoutSec` inside the `mcp` object, as shown below. An MDM deployment through a plist or the registry uses the key `mcpToolTimeoutSec`.

```json
{"mcp": {"toolTimeoutSec": "<integer>"}}
```